While building a patent research helper on Claude, Aisha reaches a gap. Her Python agent can run a search, but she has not worked out how the record of that search and its results gets back to the model.

The LangChain XML agent in the Claude Cookbook tutorial "Claude RAG agents with LangChain v1" (March 14, 2024, `langchain` 0.1.11) handles this through `agent_scratchpad`, an object passed within the agent logic that includes tool information. It has to be converted to XML before it is fed to the LLM, `claude-opus-5-5` in the tutorial. One function does the work:

```python
def convert_intermediate_steps(intermediate_steps):
    log = ""
    for action, observation in intermediate_steps:
        log += (
            f"<tool>{action.tool}</tool><tool_input>{action.tool_input}"
            f"</tool_input><observation>{observation}</observation>"
        )
    return log
```

For each `(action, observation)` pair, it appends the tool name, the tool input and the result to a single string. Aisha maps that string to `agent_scratchpad` when she defines the agent.